**Sonnet and Haiku in Claude Code**

Sonnet is a fast, capable, cost-efficient model choice in Claude Code, and it suits lighter tasks with a well-defined scope. Haiku is the fastest and cheapest option. It fits quick lookups, simple edits, and high-volume scripted runs, along with mechanical work like renames, log lines, regex explanations, and boilerplate. These descriptions are a rough guide, and `/model` shows the exact versions your account can select, because names and availability change.